# Style guide for writing tasks for agents on a self-hosted server

The way a task is written affects whether a turn in self-hosted Claude Managed Agents finishes. These three rules address failures that the author of a task can prevent or plan for.

**Rule 1: Keep hidden characters out of shell commands.** Under the `always_ask` permission policy, you expect a prompt before a `bash` call runs. A call that is denied with no prompt points to invisible or control characters in the command. The server refuses it because some of those characters can conceal text. Windows line endings and non-breaking spaces from pasted text are the likely origins. Tell the agent to write such characters as escape sequences, for example: "Write any invisible or control character in a command as an escape sequence."

**Rule 2: Divide large outputs.** When a turn ends with `tool_use_limit_reached_error`, read the start of its message. `This turn stopped because 5 model responses` means that replies ran out of room during a tool call. Rewrite the request as smaller pieces: ask for one file at a time, say, in place of a whole directory.

**Rule 3: Expect a pause in long tool chains.** The same error has another cause. The primary thread stops after 500 replies in a row that call tools with no answer in between from a client or a worker, the process that runs tools such as `bash`. An agent that calls only MCP tools can get there, and no setting raises the limit. Send a `user.message` to continue. If software sends that message for you, set a session budget, because spending is otherwise unlimited.